**What an attribute count limit drops from Claude Code's tool_decision event**

*Q: We lowered `OTEL_LOGRECORD_ATTRIBUTE_COUNT_LIMIT`. Are attributes on `tool_decision` dropped at random?*

They aren't. When the limit falls below the attribute count of a `claude_code.tool_decision` event, the OpenTelemetry SDK discards what Claude Code set last. These go first, ahead of every other attribute, in this sequence:

1. `parent_agent_id`
2. `agent_id`
3. `request_id`
4. `permission_mode`
5. `classifier_category`
6. `classifier_verdict`

Any that a given event doesn't carry are skipped. Versions matter too: the order for `permission_mode`, `classifier_category` and `classifier_verdict` holds on Claude Code v2.1.302 or later, while `parent_agent_id`, `agent_id` and `request_id` need v2.1.310 or later.